**How the dispatcher frees session volumes**

The dispatcher in self-hosted Claude Managed Agents on Kubernetes gives each session a sandbox pod and also deletes `/workspace` volumes. It usually removes a volume within about 5 minutes when the session is archived or an error ends it, and within 20 minutes when the session is deleted. To free one session's volume, archive the session after its turn ends. The dispatcher frees nothing while it can't reach your server or while the server refuses its environment key.